Anthropic's privacy impact assessment (PIA) workflow lets a lawyer ask Claude to read the prior assessments, apply the standard concerns from a Skill that holds the company's format and issues to look for, and draft a new PIA from that context. The lawyer then reviews and finalizes the document. Anthropic reports that, end-to-end, the workflow reduces time spent on each PIA from roughly two hours to thirty minutes.